# Which MCP authorization duties are yours? A guide by role

Under the Model Context Protocol (MCP) authorization specification, version 2026-07-28, security duties are split among three parties. The lists below cover selected duties for each one.

**If you build an MCP client**, name the target of every token you request. Clients MUST implement and use the `resource` parameter defined in RFC 8707 (Resource Indicators for OAuth 2.0). The rule matches the recommendation in RFC 9728 Section 7.4, and it ties each access token to its intended resource so that the token cannot be misused at a different service.

**If you build an MCP server**, validation comes ahead of any work on the request.

- You MUST validate the access token first and make sure it was issued specifically for your server.
- You MUST take all necessary steps so that unauthorized parties receive no data.
- For how to validate inbound tokens, you MUST follow the guidelines in OAuth 2.1 Section 5.2.

**If you run an authorization server that implements Client ID Metadata Documents** (client metadata documents that the server fetches), your reference is the OAuth Client ID Metadata Document specification.

- Required: you MUST consider the security implications in its Section 6. Key topics are authorization server abuse protection, `localhost` redirect URI risks and trust policies.
- Recommended: when fetching the documents, you SHOULD consider Server-Side Request Forgery (SSRF) risks, which that specification covers in its treatment of SSRF attacks.
- Optional: you MAY adopt domain-based trust policies that govern which documents you accept, as described in its Sections 6.4 and 6.8.